Rate limits and ramp limits both apply to Claude Models on Google Cloud (Anthropic managed). Anthropic manages the rate limits, even though Google Cloud handles access and billing for the offering. Ramp limits are an additional control: they cap how fast the token usage of the customer's Anthropic organization on a model can grow. Capacity planning for the offering has to account for the two together.